An analyst's Claude Code mod exports reports, and right now users type "md", "html" or "txt" into a text field, often with typos. A picker removes the problem. The `Select` element in a mod presents several options, lets the user choose one, and calls `onSelect` with that option's `value`:

```javascript
let picked = 'md'

Select({
  key: 'format',
  label: 'Format',
  value: picked,
  options: [
    { value: 'md', label: 'Markdown' },
    { value: 'html', label: 'HTML' },
    { value: 'txt', label: 'Plain text' },
  ],
  onSelect: (value) => {
    picked = value
  },
})
```

Users read the `label` of each option, while the callback gets the short `value`, so choosing HTML passes `html`. The `picked` variable, declared at the top of the mod's module, remembers the choice and feeds it back through the `value` prop.